**I've only got the short eight-character IDs for Anthropic's transparency log keys in my config. What are the full-length values I should be matching?**

Those short IDs are key hashes, just the first 4 bytes of each fingerprint, and they are selectors rather than identities. The full SHA-256 fingerprints of the keys that sign Access Transparency log checkpoints (beta) are:

```text
ecdsa_p256_sha256  1dff5fe420d49743fe444a04fc17f818eea856699dec2ebbc24df15602c74a58
ml_dsa_65          acf4766bb0f726acbfadbd97c1234eaafdc2ff8442dbc7e56f4b8ac8528d336a
```

The first belongs to the ECDSA P-256 key, the current signing key since 2026-08-17. The second belongs to the ML-DSA-65 key, which signs alongside it from 2027-02-05. Each fingerprint is the SHA-256 of the key's DER `SubjectPublicKeyInfo`, so you can compute it from a public key you hold and compare all 64 hex digits.